A biotech company is moving most employees from Claude Enterprise to Claude Desktop on a cloud provider. Its research group, led by Dr. Osei, uses Claude under a verified arrangement for life sciences work, and the IT admin has placed them on the same migration list as finance and sales.

The admin should look up the program's supported platforms first, because each Claude access program lists the platforms it supports. Dr. Osei's group uses the Life Sciences Verification Program, which is in beta and isn't yet available on third-party platforms such as cloud providers. Access under it stays on Enterprise plans, Team plans, and the API. The researchers' work under the program therefore has to remain on one of those three, and the admin should plan for that group apart from the rest of the company.